**Briefing: the rebalance rationale memo**

*What it is.* Step 5 of the portfolio-rebalance-review skill, in Anthropic's Claude for Financial Advisors plugin, gives every rebalance a memo for the compliance file, as a books-and-records item. Claude is told to read `templates/rebalance-rationale-memo.md` before writing and to keep its section headings and line labels as written.

*What it must state.* The memo covers the client objective or investment policy statement (IPS) reference, what drifted and why, what is being changed and what each change addresses, and the tax impact considered. If the household has no tax-advantaged accounts, the memo says so.

*Description versus reasons.* The draft plan table, with its columns Account, Trade (Buy or Sell), Security, Shares/$, What it addresses and Est. Tax Impact and its totals for estimated realized gains/losses, transaction costs and before/after drift, describes effects only. "What it addresses" holds a statement such as "brings Fixed Income back inside its band" and never a case for the trade. The memo draws a similar line. Under §3–§5 of the template, why each change serves the client's interest, why the benefits outweigh the costs, and the alternatives weighed are the advisor's own reasons. They appear only as the advisor gave them in the conversation, and otherwise read "— advisor to complete".

*Performance figures.* Wherever the memo cites the current-against-proposed comparison, whose results sit in the drift analysis's Before / After section, it carries the caveat that past behavior of an allocation is history and not prediction.

*Approval.* The Approval table stays empty, with no name or date, and the memo is never described as approved. Nothing in the review establishes who approved a change, and the advisor and any reviewer the firm requires sign for themselves.